The brief-section-drafter skill, part of the litigation-legal plugin in Anthropic's claude-for-legal GitHub repository, drafts one part of a legal brief at a time, and its fourth workflow step is titled "Cite everything." That step sets two requirements for Claude. Each fact in the draft must carry a record cite, meaning a Bates number, a deposition page:line reference, or an exhibit. Each legal proposition must carry a case cite that includes a pincite, a pointer to the specific place in the case that supports the point.